**In my multiagent session, I thought cost was only visible as one total for everything. Can I tell which thread is expensive or filling up its context?**

You can. The Claude Console's session viewer for Claude Managed Agents (beta) has a side panel called the Inspector, and its Threads tab breaks the session down by thread. Every thread is listed with three things: status, context size and cost. That makes it possible to compare threads at a glance. Select one for more detail, such as the agent and model it uses, its context usage and its cost.